**A terminal session, narrated: admin login, then back to the workspace**

Dana maintains one configuration for Anthropic's Terraform provider. It holds Managed Agents resources in an existing workspace, and she is adding an organization resource on the Claude API.

She begins by signing in as an organization admin:

```
ant auth login --profile admin --scope org:admin
```

She gives that profile a block of its own, leaving the default block with workspace access only. She omits `workspace_id`, which the organization block can't set.

```hcl
provider "anthropic" {
  alias           = "admin"
  organization_id = var.organization_id
  profile         = "admin"
}

resource "anthropic_workspace" "research" {
  provider = anthropic.admin
  name     = "research"
}
```

The `provider` line matters. Without it, the workspace resource would go to the unaliased default block, as every unlabeled resource does. Organization data sources need the same line.

Before planning, she deals with a side effect: each login makes its profile the active one, and at a terminal the default block follows the active profile. It should be a workspace login, so she runs:

```
ant profile activate default
```

On her new laptop no profile called `default` exists, so there she uses `ant auth login --profile default`.

A week later she runs `ant auth login --profile research` for a different organization, returns to this configuration, and the provider stops with an error before any plan or apply. Her default block, which sets no `profile`, has adopted the research login. Only an environment variable earlier in the credential lookup order would have prevented that. Running `ant profile activate default` restores the workspace login.